A legal-research assistant shows users how large their conversation has grown, and its developer notices that the token count sometimes comes back lower than expected after old tool results are trimmed. The app runs on Claude Fable 5.1, a model with preserved thinking: each `thinking` block's `signature` records the system prompt, tools and messages before it, and the Claude API checks that record when the block is sent back.

The token-counting endpoint, `/v1/messages/count_tokens`, applies this same conversation check to replayed thinking blocks, just as `/v1/messages` does. Its response depends on `thinking.block_binding.prefix_mismatch_behavior`. With `"drop_block"`, it returns 200 and leaves the dropped block out of the count, which can explain a lower number. With `"error"`, it returns the same 400 that `/v1/messages` would, along with the unpublished `anthropic-thinking-prefix-mismatch` diagnosis header when that header is present.